**I thought a tunnel URL was just a public endpoint. Can I check `https://docs.abc123.tunnel.anthropic.com/mcp` with curl before adding it to claude.ai?**

That check won't tell you whether the tunnel works. In Claude Enterprise, only Claude can send requests to an MCP tunnel domain such as `abc123.tunnel.anthropic.com`, so `curl` and a web browser are both the wrong tools for testing it.

An MCP tunnel connects a private Model Context Protocol (MCP) server to claude.ai, and the test has to come from Claude itself. Have an Owner (a member with the Owner or Primary Owner role) add your URL as a custom connector under **Organization settings > Connectors**. Then use that connector from Claude and test a tool call against your server.